**Q: We bring our own server certificate for our MCP tunnel. It hasn't expired and the CA is active on the tunnel, yet the proxy logs `tls handshake failed` on each request. What else can be wrong with it?**

Your certificate may miss one of the tunnel's certificate requirements. For MCP tunnels in Claude Enterprise, that is a separate cause from expiry and from an inactive CA, and it shows the same symptom: Anthropic rejects the proxy's certificate, and the line repeats for every request.

Check the server certificate against the requirements, then renew it with one that passes. Also look at the route name, since an underscore in it isn't covered by a wildcard certificate.